"We'll switch it on once the dashboard ships next quarter," reads the plan at a management consultancy that wants a multi-year chart of how its staff adopt Claude. The developer expects the history to be waiting whenever the code is ready.

It will not be. The Compliance API Activity Feed retains activities for 6 years, which is ample for a long trend line, but recording is not retroactive. It begins when the Compliance API is first enabled for the organization, and earlier activity is not backfilled. Enabling it now, ahead of the dashboard, starts the record; the importer can read those months later from `/v1/compliance/activities`.

There is one exception. For an organization enrolled in Access Transparency, Access Transparency events are recorded even while the Compliance API is off. Those events do not stand in for other activity, so the chart's coverage starts on the enablement date.